**monday.com AI Connector: core capabilities**

The monday.com AI Connector, according to its Claude marketplace listing, brings monday.com's core platform capabilities directly to agents and AI assistants. The listing names five kinds of supported action: searching boards, creating and updating items and columns, assigning owners, setting timelines, and posting updates. It says these enable a wide range of work management and CRM (customer relationship management) use cases across teams and departments.